**A helper that shares the session agent's model and tools**

If a delegated task in Claude Managed Agents (beta) needs nothing beyond the model, tools, MCP servers, and skills that the session's agent already has, no separate agent has to be created. The agent, or a dynamic workflow, can define an unsaved helper while handing out the work, and a workflow gives each helper a system prompt it writes itself. This is an inline agent. It is allowed by default, and `subagents.inline_agents` and `workflows.inline_agents` switch it off or on. The `multiagent_20261001` type involved isn't offered on Amazon Bedrock.